**Q: If I update a Workspace's inference data privacy settings in the Claude platform's beta Workspaces API and send only one member, the others stay as they were, correct?**

Correct. The update object is `BetaInferenceDataPrivacyUpdateParam`, and any member that you omit from it is left unchanged. The object carries changes to where the Workspace's retained inference data and transcript copies go, and to whether Anthropic's human review applies, so you include only the members that you want to change.

One rule goes with this: a member cannot be null. To leave a setting alone, leave its key out of the object entirely. The matching object for creation, `BetaInferenceDataPrivacyCreateParam`, also forbids null members.